A release manager's bot posts an agent-written project summary to the team channel. One morning it posted an error message as though it were the summary, because the script checked only that the run reported success.

In the Claude Agent SDK, a `ResultMessage` (the message that ends the agent loop) can have subtype `"success"` while `is_error` is true. Handling it takes three branches. Success with `is_error` true is an error, with its text in `message.result`. Success without `is_error` puts the final output in `message.result`. Any other subtype means the run stopped.

```python
if isinstance(message, ResultMessage):
    if message.subtype == "success" and message.is_error:
        print(f"Error: {message.result}")
    elif message.subtype == "success":
        print(message.result)
    else:
        print(f"Stopped: {message.subtype}")
```

This Python fragment belongs inside the `query()` loop, with `ResultMessage` imported from `claude_agent_sdk`. TypeScript uses the same fields after checking `message.type === "result"`.